A research lab wants its scientists to use add-ons written in Python inside Claude Desktop on third-party (3P). IT coordinator Felipe turned them on, but they fail on the lab network, which blocks everything that isn't on an allowlist.

Python-based desktop extensions need their own set of hosts. When they are enabled, Felipe allows these on the perimeter firewall:

- `github.com`
- `objects.githubusercontent.com`
- `release-assets.githubusercontent.com`
- `pypi.org`
- `files.pythonhosted.org`
- `downloads.claude.ai`, unless `disableAutoUpdates` is `true`

The last entry depends on the auto-update setting: with `disableAutoUpdates` set to `true`, Python-based extensions don't require it. Devices that use the standard installer need `downloads.claude.ai` anyway, whatever the settings are. Felipe adds the hosts as hostname (SNI) rules for HTTPS on port 443.